Staff at a game studio run an agent that tidies localisation files. During long stretches the console is blank, and nobody can tell whether it is busy with a tool or has hit a failure.

Two event types in the Claude Managed Agents session stream supply that information. An `agent.tool_use` event reports a tool call, and the PHP SDK exposes the tool's name as `$event->name`. A `session.error` event reports an error, and its message is read with the null-safe operator and a fallback:

```php
foreach ($stream as $event) {
    match ($event->type) {
        'agent.tool_use' => print("\n[Using tool: {$event->name}]\n"),
        'session.error' => printf("\n[Error: %s]", $event->error?->message ?? 'unknown'),
        default => null,
    };
}
```

`$stream` comes from the beta method `$client->beta->sessions->events->streamStream()`. The expression `$event->error?->message ?? 'unknown'` prints `unknown` when no message is present, and the `default` arm lets other event types pass.